The Compliance API must be on before an organization sets up customer-managed encryption keys (CMEK) with Azure Key Vault. Two more organization-level conditions apply in Claude: CMEK is turned on, and Anthropic has approved the organization for Access Transparency. The person doing the setup is an Organization Admin on Claude Platform, or an Owner or Primary Owner on Claude Enterprise. On Claude Enterprise, learn beforehand which features turn off or change.